**Q: Where could you still get Haiku 4.5 after the October 2026 swap to Haiku 5.5?**

Anthropic named three places in its Claude changelog entry of Oct 29, 2026. On the day Claude Haiku 4.5 left the model selector (the model-picking menu) for Free, Pro, and Max users, it remained available in Claude Code, on Team and Enterprise plans, and on the Claude Platform API. The removal itself was described for chat, Claude Cowork, and Claude Design on those three individual plans. A developer calling Haiku 4.5 through the Claude Platform API, or an employee on a Team plan, therefore still had access to the model as of that date.